A podcast post-production assistant has a "meticulous pass" setting. Its developer rewrites the opening instructions whenever the setting changes, and the cached start of each conversation is lost every time.

Mid-conversation system messages on the Claude API solve this: they are `{"role": "system"}` entries placed inside `messages`, available on supported models and platforms. Anthropic's Python orchestration mode example, which runs `claude-opus-5-6`, builds every user turn in one order. The user's text is appended first. Any system message that is due comes next: an exit notice, the full mode text on entry, or a periodic refresher.

```python
self.messages.append({"role": "user", "content": user_input})
self.messages.extend(self._due_system_messages())
# each due item looks like {"role": "system", "content": MODE_ENTER}
```

This order meets the placement rule that a system message follows a user turn. It also leaves every cached byte ahead of the notice untouched, and the top-level `system` field stays as it was.